Several user messages in a row, with no reply between them, trip an alert in a bank's conversation-health checker. The session was a long Claude Code refactoring job.

The checker uses the Compliance API's local session transcripts, offered to Claude Enterprise organizations for sessions on users' machines. When a client rewrites or compacts its conversation history mid-session, for example after context compaction, the transcript inserts a marker message at that point and continues with the new content the client sent.

An extra rule applies when the organization has a finite retention period and that new content includes assistant messages. The transcript withholds the new content up to and including its last assistant message, a second marker notes this, and only the user messages after that point appear, followed by the rest of the session. The checker can spot markers by `provenance.type` of `synthetic_marker` and skip its alternation test there.